**Questions and answers about Kapture Browser Automation**

*What is it?*
Kapture Browser Automation is a plugin for controlling web browsers. It does so through the Model Context Protocol (MCP), using Chrome DevTools.

*Where is it listed?*
The plugin appears in the Claude marketplace, at claude.com/marketplace/plugins/kapture-browser-automation.

*How many tools does it provide?*
There are 21. In the order of the marketplace listing, they are:

```
list_tabs
tab_detail
navigate
back
forward
reload
show
click
hover
focus
blur
fill
select
keypress
screenshot
dom
elements
elementsFromPoint
console_logs
new_tab
close
```

*Which of the tools mention tabs by name?*
Three do: `list_tabs` and `tab_detail`, which open the list, and `new_tab`, which comes second to last, just before `close`.

*Is there more than one tool named for elements?*
Yes. Kapture has both `elements` and `elementsFromPoint`, and they follow `dom` in the list.

*Can only one browser connection be used at a time?*
No. Kapture supports multiple simultaneous browser connections, and the listing counts this among the plugin's key features.

*What part does each technology in its description play?*
MCP is the protocol through which the browser is controlled, and Chrome DevTools is the means that Kapture uses for that control. The listing's summary line joins the two: "Control web browsers through the Model Context Protocol using Chrome DevTools."